`on_unsubscribe`, the server SDK hook that tears down an upstream listener in SEP-3415 (MCP Events Extension, non-normative SDK guidance, created 2026-10-05), fires at different moments depending on the delivery mode. Push fires it when the stream closes. Webhook fires it when `events/unsubscribe` is called or when the subscription's TTL lapses. Poll has no explicit end-of-life signal, because the client simply stops calling `events/poll`; the SDK uses an expiring lease for that mode.